**One type for both single-choice MCP enums**

The two one-choice enum forms in Model Context Protocol (MCP) proposal SEP-1330 (created 2025-08-11) start with the same fields and differ in how they list values:

```typescript
// shared by both forms
type: "string";
title?: string;
description?: string;

// UntitledSingleSelectEnumSchema adds
enum: string[];

// TitledSingleSelectEnumSchema adds
oneOf: Array<{ const: string; title: string }>;
```

TypeScript code that has to accept either form can refer to their union, `UntitledSingleSelectEnumSchema | TitledSingleSelectEnumSchema`, which the proposal named `SingleSelectEnumSchema`. Later revisions to the protocol are recorded in the MCP changelog and current specification, since SEP-1330 is preserved unchanged.